Lowering the effort level in Claude Code suits tasks known to be simple, ones that should not need much time, many turns, many tool calls or many document reads. Effort is the setting for how many resources the model spends. The method is gradual: once that type of task has been run at the default, run it one level lower and look for a difference in quality. If none appears, drop another single level, and continue until a difference shows.